# Reference: four current limitations of Claude Docs

Claude Docs is the Claude feature for drafting, editing, and sharing rich-text documents. The limits below affect different readers: people who present data, people who use a keyboard or VoiceOver, and organization administrators.

| Area | Limitation | What to do |
|---|---|---|
| Charts and diagrams | They don't refresh automatically | Ask Claude to pull the latest data from your connected apps |
| VoiceOver | It doesn't read text as you type or move through a doc in Chrome 150 to 152 or in Claude Desktop | Use Chrome 153 or later; Safari works too |
| Version history | In an artifact panel too narrow to show it beside the text, it opens over the text | Be aware that Tab from the doc's toolbar doesn't reach it yet |
| Compliance API | Activity inside a doc isn't recorded yet | Expect no records of edits or comments |

The chart limit applies even when the numbers come from a connected app such as Salesforce or Google Sheets. A chart shows the data Claude last pulled, so a doc reused from week to week needs a refresh request each time the figures change.

The VoiceOver limit is tied to where the doc is open. Someone who gets no spoken text while typing in Claude Desktop can open the same doc in Safari or in Chrome 153 or later.

The version history limit depends on layout and arises only when the artifact panel, the area that displays the doc, lacks the width to put the history next to the text.